**The sandboxed shell's copy of the PAC script**

The sandboxed shell in Claude Desktop on 3P, the isolated environment where task commands execute, works from its own copy of the PAC (proxy auto-configuration) script on macOS and Windows. The app downloads the copy from the address in the OS proxy settings when the sandbox starts. Without a copy, the shell's commands connect directly, or through a proxy server that the OS proxy settings also name.